The action-creator skill, which writes one-click email action templates for the email-agent demo in Anthropic's claude-agent-sdk-demos repository, opens its best practices with three rules about specificity. Templates should be tailored to the user's actual vendors, customers, teams and processes. Names should be descriptive and reflect the operation, not generic like "send-email". Parameter schemas, which define the values that vary per execution, should be rich, with clear parameter types and descriptions.